**The new session works and the old one works, but `v1alpha1` still shows**

Two successful commands aren't enough to call a sandbox move finished. Say an operator of self-hosted Claude Managed Agents on GKE has switched to the `v1beta1` Agent Sandbox API, and both a new session and an older one respond normally, yet one version check reports `v1alpha1`. The maintenance exclusion must stay. It can be removed only once both sessions can run a command and neither version check shows `v1alpha1`, which together make up the migration check.